Months ago, a developer at a furniture retailer created an assembly-help agent with `ant beta:agents create`. Now he writes `agents/assembly.md` with identical settings, applies it, and ends up with two agents. `ant apply` (`ant` CLI 1.30.0 or later) manages only what appears in `claude-lock.json`, the lockfile mapping each file to a resource ID. It can't adopt a resource made with that command or in the Claude Console, so a file describing an existing agent produces a second one.

There is one exception. An agent downloaded from the Console with **Export as code** comes with its own `claude-lock.json`. Applying that download updates the resources built in the Console and doesn't duplicate them. Commit the included lockfile along with the exported files so later runs find the same resources.